**Decision guide: matching a Unity project to a Zoom Video SDK scenario**

A developer who wants a Zoom session inside a Unity application can check the idea against the five scenarios in the Zoom plugin's `video-sdk` skill. The plugin is a partner-built Claude plugin in Anthropic's knowledge-work-plugins repository on GitHub, and the scenarios appear in `partner-built/zoom-plugin/skills/video-sdk/unity/scenarios/high-level-scenarios.md`.

Start with the purpose of the project:

- If it is an event, the match is interactive virtual events.
- If it teaches people, the match is training simulators with a live instructor.
- If it helps a customer, the match is support walkthrough spaces.
- If it shows a product, the match is product demo theaters.
- If it involves mixed reality, the match is experimental mixed-reality collaboration.

Two of these answers bring a design question to settle early.

**Does a live instructor lead the session?** In the training scenario, instructor-led sessions are embedded into simulation environments. Participants come in through tokenized joins, that is, joins that use a token, and these are mapped to training cohorts. The project therefore has to work out how joins correspond to its cohorts.

**Does session media go into a custom rendering pipeline?** That integration is what defines the mixed-reality scenario, the only one of the five labeled experimental. It comes with a condition: the design needs an explicit fallback for when the wrapper's feature parity is incomplete, meaning that the wrapper does not offer the full set of features.